For searching and analyzing customer feedback with Claude, the Claude marketplace lists a plugin called Unwrap. Someone who wants it can open claude.com/marketplace/plugins/unwrap and select "Add to Claude" on that listing. The description there opens with the sentence "Search and analyze your customer feedback with Unwrap."